A graduate student, Tomás, has opened the Claude Cookbook notebook "Multi-agent teams under latency pressure and budgets" and wants to try both ways of hurrying a team of Claude agents. He was about to duplicate the notebook and edit the prompts in each copy.

Copies are unnecessary, because the notebook's Python function `run_team` selects the variant, called an arm, by keyword argument. `QUESTION` is the task string given to the lead agent.

```python
# pressure arm: shared clock plus one time-matters sentence
result = await run_team(QUESTION, latency_pressure=True)

# budget arm: a 60-second budget on the clock line
result = await run_team(QUESTION, latency_budget_seconds=60)
```

The budget arm adds no prompt text; the second number on the clock line is all that any agent is told. The notebook needs Python 3.11 or newer and defaults to `claude-fable-5-1`. On Claude Opus 5 and earlier the approach is not fully tested.